A developer at a telehealth company wants Claude to debug a script in his terminal, and the script reads real patient records. His company turned on HIPAA for its Claude Enterprise plan last month, so he assumes he is clear.

He isn't yet. Enabling HIPAA alone doesn't bring Claude Code or Cowork under the Business Associate Agreement (BAA). The organization's Primary Owner must also apply the HIPAA configuration to Claude Code (local mode) and Cowork (local mode). Claude Code (local mode) means Claude Code in the terminal and in the Code tab of Claude Desktop. Cowork (local mode) means Cowork in Claude Desktop.

This configuration is currently available only to organizations with an Anthropic account team, and the Primary Owner can't remove it once applied. Until then, Claude Code is covered only if zero data retention (ZDR) is enabled.